**Approved** and **Not approved** are the two results of Anthropic's review of a Linked billing app (Claude Platform OAuth, beta). Approval makes the app live: the OAuth apps page in the Claude Console shows **Active**, and **Who can link** reads **Any Claude user**. After **Not approved**, you can't publish the app again yourself. The app's page displays the result. Anthropic also usually emails it to the person who published the app or, when the review covered a change to a live app, to the person who saved that change.